The Breezing connector, which links Claude to the crypto accounting software Breezing, is set up in four steps. The user signs in to Breezing and creates an API key under Company settings. Next, the user adds the Breezing connector in Claude and pastes the key on the authorization page. Documentation for the connector is at https://learn.breezing.io/mcp/introduction.